Claude Code's `/rewind` command removes denied content from a session after Inference hooks, the Claude Enterprise check by an organization's AI security server, block a request. The steps are:

1. Run `/rewind`.
2. Select the prompt that first brought the content in.
3. Select **Restore conversation** if asked.
4. Edit or clear the prompt that returns to the input field.

A user who prefers to start over runs `/clear`.